**`permissionDecisionReason` in Claude Code PreModelSwitch output**

`permissionDecisionReason` is the explanatory text that a PreModelSwitch hook returns in `hookSpecificOutput` next to `permissionDecision`. PreModelSwitch runs before a requested model switch in Claude Code v2.1.251 or later. Where the text ends up depends on the decision. With `"deny"`, the user sees it as the reason the switch was blocked, or, for a `set_model` request, it comes back as the error. With `"ask"`, it appears in the confirmation prompt. With `"allow"`, Claude Code ignores it.